**Showing plugin authors everything that is wrong**

To give a plugin author the whole list of problems from a marketplace validation, pass along the text rather than the code. In the Claude Enterprise Plugins API, a plugin that synchronization would skip gets one `plugin_errors` entry, however many problems it has. The messages are combined in that entry's `error` field. Only the first problem is identified by `error_code`, so a build notification that prints just the code hides the second and later problems.